**We never set effort explicitly. After upgrading from Claude Sonnet 5 to Claude Sonnet 5.6, what shifts under our feet?**

Your effort level does. On the Claude API, the effort parameter defaults to `high` on Claude Sonnet 5 but to `medium` on Claude Sonnet 5.6, so requests that omit it move down. Two more things change. Adaptive thinking, where the model decides how much to think, becomes always on in Claude Sonnet 5.6. The reliable knowledge cutoff also advances from January 2026 to October 2026.

What stays put is the base price of $2 input and $10 output per million tokens, the 1M-token context window, and the 128K max output on the synchronous Messages API.